**Keeping a TRES Finance rollup rule active for future transactions**

For a rollup rule to go on aggregating new matching transactions, its `startDate` and `endDate` are simply left unset. Without them, TRES Finance applies the rule from the beginning of time with no end. Dates are added only if the user explicitly asks for a bounded rule. Leaving rules open-ended in this way is the normal practice of the tres-rollup-rules skill, part of the TRES Finance plugin for Claude Code.